**Q: My Zoom Contact Center iOS project is going to need sign-in and identity at some point, and we may also build something that runs inside the Zoom client. Does the Zoom plugin's iOS skill say where to go for those?**

It names a skill for each. Under the heading "Common Chains", the `contact-center/ios` skill points to two other skills in the partner-built Zoom plugin, which is in Anthropic's `anthropics/knowledge-work-plugins` repository. For Contact Center apps running in the Zoom client, it points to the `zoom-apps-sdk` skill at `../../zoom-apps-sdk/SKILL.md`. For OAuth and identity, it points to the `oauth` skill at `../../oauth/SKILL.md`. The `contact-center/ios` skill itself covers the Zoom Contact Center SDK for iOS.